Among the pitfalls listed in the Team Chat API token management example of the partner-built Zoom plugin (in Anthropic's knowledge-work-plugins GitHub repository) is a warning about refresh tokens. The `refresh_token` an app stores for each user is not permanent: it can expire, and it can be revoked. Two cases are given: the user removes the app, or an admin blocks the app.